A business-school student preparing a case discussion asked why a company that makes AI models would give credits and time to small companies that merely build on them.

Anthropic gave its answer when it expanded Claude Startups, its program for founders building on Claude, on October 6, 2026. Anthropic says it created the program because it believes "the benefits of AI will reach most people through the companies that build on top of models, rather than through the models alone." From that belief it concludes that partnering closely with founders and developers is central to its mission. Anthropic expects AI to equip those companies to bring society faster scientific discoveries, entirely new categories of products and more capable businesses, and it presents Claude Startups as its way of helping more of them get started.